Hallucination reduction is a guardrail topic for applications built on Claude Platform. A hallucination is output that is incorrect or unsupported by the material at hand. Three techniques help minimize hallucinations in Claude's outputs. The first is allowing uncertainty in the response. The second is grounding responses in direct quotes. The third is verifying claims with citations.